The purpose of fallback credit, a Claude Platform beta enabled with the header `fallback-credit-2026-07-01`, is to stop a conversation's caching from being paid for twice. It applies when a request is refused and the developer retries it on a different model, called the fallback model. Tokens that the refused request read from its cache are then billed on the retry at the fallback model's cache read price. The feature itself has no charge, and everything else on the retry is billed at the usual model prices.